**`--url http://localhost:8080` is required in the manual MCP tunnel flow**

`--url http://localhost:8080` names the target to which cloudflared forwards incoming requests, namely the tunnel's proxy. In the manual Docker Compose install of MCP tunnels on Claude Platform (research preview), no ingress rules are pushed, so the flag has to be present. Remove it and cloudflared has no route, which makes it answer each request with a 503. Keep the command intact:

```yaml
command: tunnel --no-autoupdate run --url http://localhost:8080
```